To know which of two price sets a request will pay, add up all of its input tokens: uncached input, cache reads and cache writes from prompt caching. A total above 100,000 tokens puts the request on the higher prices. For example, 90,000 tokens read from cache plus 20,000 new input tokens make a 110,000-token prompt, which is over the threshold. The model that Claude Platform prices this way, by the length of the prompt, is Claude Haiku 5.5.